Custom tools in Claude Managed Agents (beta) are declared with JSON Schema and executed by your client. The timing differs from a Messages API agent, where tools run inside a request loop that you wrote. With Managed Agents the client acts on events from the session: when an `agent.custom_tool_use` event arrives, it runs the corresponding tool.